**We read Terraform outputs to launch Managed Agents sessions by hand. Now we want one every Monday morning. Wrap that script in a timer?**

For recurring runs, pick a scheduled deployment. With the Anthropic Terraform provider, that's the choice whenever sessions need to start on a schedule, in place of starting them from Terraform outputs.

Your current approach exists because sessions aren't Terraform resources: you output values such as the agent's `id` and the `environment_id`, then hand them to the SDK's method for creating a session. That still suits the sessions you start yourself. One caution once you rely on deployments: destroying or replacing an agent permanently archives all of its deployments, and the plan doesn't show it.